After upgrading to a newer model, an engineer at a car rental company sees little improvement in her rigidly staged multi-agent system. She asks whether the scaffolding is the obstacle.

It often is, according to Anthropic's October 22, 2026 article "Building agents: When to fold subagents into your main agent loop." Starting with Opus 4.5, it says, models became capable of managing far more in a single loop than most teams expected. Thinking cannot be turned off on Opus 5.5 and Fable 5.1, and recent models increasingly narrate their progress and check their work, which makes some elements of the harness (the code around the model) redundant. Anthropic adds that a simpler loop is easier to move to the next model. In customer migrations it has helped with, rigid multi-agent structures were often what stopped the new model from doing more of the work.